**Q: Examples for Managed Agents async tools call `Anthropic()` with no arguments. How does it authenticate, and what else am I missing before I start?**

The empty constructor relies on a credential that the SDK can find on its own, such as your CLI sign-in, so set that up first.

```python
from anthropic import Anthropic

client = Anthropic()
```

A program for async tools in Claude Managed Agents (beta, header `managed-agents-2026-04-01`) has two other prerequisites. You need the latest version of the SDK, so upgrade your Python package if it's behind. You also need an agent environment. With the credential, the current SDK and the environment in place, you can create an agent with a custom tool, create a session with async tools turned on, and write the client that runs the tool in the background.